Stating by how much a company beat or missed consensus, in dollars or in percent, is required for both revenue and earnings per share (EPS) in an earnings update. The same analysis compares key segments with expectations and has to give the reasons the results diverged. These requirements make up the beat/miss analysis stage of the earnings command in the equity-research plugin of Anthropic's anthropics/financial-services repository.